Pallets of packaging film arrived at Dwayne's plant on December 28, but the vendor has not sent a bill, and the books close on the 31st. As the plant accountant, he needs December to show that cost.

This calls for an accounts payable accrual, the `ap-accrual` type in the journal-entry skill of Anthropic's finance plugin. It covers goods or services received but not invoiced by period end. Because no invoice exists yet, the skill has the amounts calculated from purchase order (PO) receipts, contracts or estimates. The entry debits expense accounts, or asset accounts for capitalizable items, and credits accrued liabilities. Dwayne would run:

```
/je ap-accrual 2024-12
```

The PO receipt for the film supplies the amount. Had the delivery been a capitalizable item, the debit would go to an asset account. A qualified financial professional should review the entry before posting.